Nothing executes on Anthropic's side when Claude asks to run a test suite or rewrite a file through the Claude API's bash or text editor tool. The request arrives at the developer's application as a `tool_use` block, the application carries it out, and a `tool_result` goes back. A team that wants those commands isolated has to stand up its own container or virtual machine, because Anthropic does not host a sandbox for them. Tools that work this way, including `bash_20250124` and `text_editor_20250728`, are called client-side or client-executed tools.